Region selection for Claude sometimes happens outside the request body. With an Azure-hosted deployment of Claude in Microsoft Foundry, choosing the US Data Zone Standard deployment type holds inference inside the United States. With Amazon Bedrock or Claude Models on Google Cloud (Google managed), the endpoint URL or the inference profile sets the region. None of these three platforms uses the Messages API parameter that serves this purpose on the first-party Claude API, `inference_geo`.